**`claude agents`**

`claude agents` opens agent view, the Claude Code feature for monitoring and dispatching parallel background sessions. An interactive terminal is required to open agent view. The `--cwd <path>` option narrows the display so that only sessions started under the given directory are shown.

```bash
claude agents
claude agents --cwd <path>
```

Replace `<path>` with the directory whose sessions you want to see.